**The rejoin flow in the Zoom Contact Center iOS SDK**

The rejoin flow is a four-step procedure described in the iOS SDK lifecycle reference of the partner-built Zoom plugin, in Anthropic's `knowledge-work-plugins` repository. It begins with configuration of the app URL scheme and the admin rejoin URL. The app then forwards the `open url` callback to a rejoin handler. Third, it calls the video service rejoin API with a prepared `ZoomCCItem`, the item type also used in service initialization. In the completion block, it pushes the returned view controller.